**Practice problems: predicting multiagent behavior in Claude Managed Agents (beta)**

Each problem assumes a coordinator, the agent that delegates within a session, whose `multiagent` block has the type `multiagent_20261001`. That type is unavailable on Amazon Bedrock, which takes only `coordinator`. The roster here has two entries: a summarizer referenced by ID and `{"type": "self"}`.

**1. What must `sessions.create()` be told about the summarizer?**
Nothing. The roster comes from the coordinator's configuration, so passing the coordinator's ID as `agent` is sufficient, exactly as for an agent that works alone.

**2. How does the coordinator find and reach its team when no custom tools were written for that?**
Its thread is given two delegation tools automatically. `list_agents` shows the roster, and `send_to_agent` assigns a task to a member or sends it a message.

**3. What does the second entry add?**
`{"type": "self"}` permits the coordinator to spawn copies of itself, in addition to the summarizer.

**4. The session is created with `agent_with_overrides`, which overrides agent configuration for one session. Who is affected?**
The coordinator and every `self` copy it spawns. The summarizer is untouched: a roster agent referenced by ID always runs with the configuration it was created with.

**5. A developer updates the roster to add a "translation lead" that has its own `multiagent` block and three workers. Do those workers join the team?**
They do not, and the update does not succeed. Delegation goes one level deep, and the platform enforces this with a validation error on the create or update call instead of quietly flattening the hierarchy. The result is the same whether the nested block uses `multiagent_20261001` or the older `coordinator` type.